A Legal Builder Hub user who wants `/skills-qa` to be less strict is meant to be steered toward the middle strictness band instead of switching the check off. The `customize` skill in Anthropic's claude-for-legal repository has Claude flag such a move as guardrail degradation, reasoning that disabling the checks defeats the purpose of `/skills-qa`. Those checks, made up of nine design parameters, three legal failure modes and a trust-surface check, come from the Legal Skill Design Framework.